Priya, a backend developer, keeps pasting the same release checklist into Claude Code and wants to save it once. A teammate's example had several settings at the top, and she is unsure how many she has to fill in.

An Agent Skill fits this need. A skill is a directory with a SKILL.md file, and the YAML block at the top of that file, the frontmatter, holds its metadata. Only two fields are required, `name` and `description`, and a basic skill works with just those:

```yaml
---
name: release-checklist
description: Walks through the release checklist. Use when preparing a release.
---
```

The fields `allowed-tools` and `model` are optional, so Priya can add them later. The agent skills open standard defines the core frontmatter fields, and Claude Code adds a few of its own, such as `model`.